Unless its listener sits on a loopback IP address or behind a TLS terminator, Claude Code's self-hosted Agent Proxy needs a certificate and private key in PEM form to serve TLS to runners. Each address runners use must appear as a `DNS:` or `IP:` subject alternative name, and `serverAuth` must be allowed. The signer is the serving CA, a certificate authority marked `basicConstraints=critical,CA:TRUE` that allows certificate signing. These files are the listener certificate and key, set with `SELF_HOSTED_AGENT_PROXY_TLS_CERT_FILE` and `SELF_HOSTED_AGENT_PROXY_TLS_KEY_FILE`.